A data analyst at a nonprofit is sorting the organization's MCP servers into those that came from the directory and those that were custom additions. So far he has been guessing from each server's web address.

The `BetaConnector` object settles it. This object, returned by the Claude API's Get Connector endpoint (`GET /v1/organizations/connectors/{connector_id}`), describes a remote MCP server that the organization has added. Its `installation_source` is `directory` exactly when `directory_connector` is set, so checking either field gives the same answer. Another value of `installation_source` is `custom`. His report can group on `installation_source` and read `directory_connector` only for records marked `directory`.

Every request includes `anthropic-beta: ce-connectors-2026-09-16`, or it returns `404`. The Connectors API is in beta and available to Claude Enterprise organizations only, not to Claude Platform (Claude Console) organizations or organizations with HIPAA readiness enabled.